At a county archive, Ingrid's agent describes photographs well when her tool returns JPEGs. When the tool returns the TIFF scans of old maps, Claude mentions only a file path and says nothing about what the map shows.

The format explains the difference. With Claude Agent SDK custom tools, an image returned in the result reaches Claude as visual input when it is PNG, JPEG, GIF, or WebP. An image of any other type is saved to disk, and Claude receives its file path as text in place of the picture.

To let Claude see the maps, Ingrid's handler should convert each scan to one of the four visual formats before returning it, base64-encode the converted bytes into the image block's `data` field, and set the required `mimeType` to match, such as `image/png`.